To keep refused requests to a short window when switching which Claude organization a linked customer is billed through, line up the approver before doing anything else. That person needs the Admin or Billing role in the organization you are moving to. Timing matters in Claude Platform OAuth's Linked billing beta because unlinking cuts off customer-billed requests, and approval alone doesn't restore them: refusals continue until you have exchanged the code of the new organization's approval.